# Self-test: Console Admin API keys and the Safety Cases API

These exercises concern Claude Platform, where a Console Admin API key is the credential for the Safety Cases API (beta, part of the Compliance API). A Safety Case is a case that Anthropic sends an organization to investigate and answer.

**1. An organization admin is creating the key. Which scopes should the admin choose?**
None, because there is nothing to select. The key receives `read:compliance_review_cases` and `write:compliance_review_cases` automatically.

**2. Does a key made last year, before the API was available to the organization, pick up those scopes later?**
No. Only a key created while the API is available gets the access, and an earlier key never gains it. Keys of a test organization don't get it either.

**3. What does each scope permit?**
The read scope covers listing and reading Safety Cases and Safety Notices. The write scope covers responding to a Safety Case.

**4. A tool reads a Safety Case and finds no prompt text. Is that a bug?**
No. Safety Cases and Safety Notices never contain a message's prompt or response. Reading the flagged message calls for an access token.

**5. Can the key manage workspaces? Can it see a sibling organization's Safety Cases?**
It can manage workspaces, since it keeps every other ability of a Console Admin API key. It sees only its own organization's Safety Cases, even under a parent organization.

**6. With the key in `ANTHROPIC_ADMIN_KEY`, a list request returns 404. What next?**
A 401, 403, or 404 means that this key can't list Safety Cases. Confirm that the whole key was sent, then create another Console Admin API key and retry. A 403 or 404 from the replacement shows that the API isn't available to the organization.